**Does Learn with Coursera stop once it has given me a resource?**

It keeps going. After delivering content, the Learn with Coursera plugin from the Claude plugin marketplace maps a personalized learning path forward. That path is based on two things about you: your professional context and your goals. The sequence is that you first receive a resource from Coursera's catalog, which may be a structured course, a hands-on project, a short video or a live roleplay session, and the mapping of what to do next follows. The plugin needs the Coursera connector enabled for catalog search and content delivery.